In a notebook, a data analyst asks Claude on Vertex AI for a one-sentence description of a fake database and tries to get the answer incrementally. The first lines of output contain no sentence at all, and she suspects a mistake. Her code uses response streaming in the Python SDK:

```python
stream = client.messages.create(
    model=model,
    max_tokens=1000,
    messages=messages,
    stream=True
)

for event in stream:
    print(event)
```

The output is as expected. With `stream=True`, the printed events begin with a `RawMessageStartEvent` and then a `RawContentBlockStartEvent`. These match the MessageStart event type, which says that a new message is being sent, and the ContentBlockStart type, which opens a new block containing text, tool use, or other content. The sentence she asked for arrives further down, in chunks carried by the ContentBlockDelta events.